`store.backend` (`CMA_STORE__BACKEND`) selects where a self-hosted Claude Managed Agents server keeps its data. The default is `memory`, which a restart erases. The other value, `postgres`, requires a PostgreSQL connection string in `store.database_url` (`CMA_STORE__DATABASE_URL`), a setting with no default. The remaining database settings, covering connection strings, the pool, event polling, and credential encryption, apply only with `store.backend: postgres`.

```yaml
store:
  backend: postgres
```